The airline support assistant in Claude Platform's examples shows how a question-answering product can be non-promptable, as opposed to promptable, the other class for offerings built on Claude. End customers ask questions in their own words. The answers draw only on the airline's flight data, its policies, and the customer's bookings. Each answer is checked against those sources before display, and other requests are declined. The stated reason is limited output. This describes a typical version, and a particular airline's product is classified by what its own end customers can do.